**Threat model: federated Anthropic tokens and outside contributors**

*Asset.* A short-lived Anthropic access token for the Claude API, issued through Workload Identity Federation (WIF) to any GitHub Actions run that satisfies a federation rule. The rule's `match` block is compared with claims in GitHub's identity token, including `sub`, which encodes the repository and the trigger.

*Actor.* Any person able to open a pull request against a repository that the rule matches.

*Weakness.* A rule whose only condition is this prefix:

```json
{ "subject_prefix": "repo:your-org/*" }
```

Every repository in the organization fits it. Since no `ref` constraint accompanies it, `pull_request` runs triggered from forks fit it as well, and the actor could obtain a federated Anthropic token.

*Mitigations.* Reduce `match` to the narrowest scope that the use case allows.

1. **Name one repository.** With `subject_prefix: "repo:your-org/your-repo:*"`, the organization's other repositories stop matching. The wildcard still spans event types within that repository, so pair it with a `ref` constraint under `claims`.
2. **Name one environment for deploy jobs.** Use `subject_prefix: "repo:your-org/your-repo:environment:production"`, then configure required reviewers on that environment in GitHub to gate it.
3. **Check the owner separately.** Placing `"repository_owner": "your-org"` under `claims` is a defense-in-depth measure against edge cases in parsing `sub`.

*Resulting `match` block for a deploy job:*

```json
{
  "subject_prefix": "repo:your-org/your-repo:environment:production",
  "audience": "https://api.anthropic.com",
  "claims": { "repository_owner": "your-org" }
}
```